A developer building a call-quality meter for a language tutoring app on Windows wants to measure loudness from the sound arriving in a session. She needs to know what format the bytes are in and how many there are.

The Zoom Video SDK Windows API reference, part of the partner-built Zoom plugin in anthropics/knowledge-work-plugins, defines the raw audio interface `AudioRawData`:

```cpp
class AudioRawData {
public:
    virtual char* GetBuffer() = 0;           // PCM 16-bit buffer
    virtual unsigned int GetBufferLen() = 0; // Buffer length in bytes
    virtual unsigned int GetSampleRate() = 0;// Sample rate (Hz)
    virtual unsigned int GetChannelNum() = 0;// Channels (1=mono, 2=stereo)
    virtual unsigned long long GetTimeStamp() = 0;
};
```

`GetBuffer()` hands her 16-bit PCM, and `GetBufferLen()` counts bytes, not samples. `GetSampleRate()` gives hertz, `GetChannelNum()` returns 1 for mono or 2 for stereo, and `GetTimeStamp()` supplies a timestamp for ordering her readings.